**The allowlist filter in Claude for M365**

The allowlist filter is what the Claude for M365 add-in applies to diagnostic traces and logs before sending them to Anthropic. Every field not on the allowlist is removed, so conversation text, document contents, file names, and the names of connectors and their tools are excluded. Metrics do not pass through the same mechanism. For those, the add-in removes a list of fields, and that list includes file names and connector names.